**Q: Do tool definitions get cached too, or only the system prompt and chat messages?**

Tool definitions are included. Prompt caching in the Claude Messages API covers the full prefix of a request, and that prefix runs in a fixed order: `tools` first, `system` second, `messages` third. The cached portion extends up to and including the block designated with `cache_control`.

Suppose you mark a block inside `messages`. The cached prefix then consists of your `tools`, your `system` prompt, and the message content through that marked block. If you mark a block in `system`, the prefix covers `tools` and the system content through that block, and it stops before `messages`.